**Worked Example: A Bakery Owner Rebuilds an Existing Site with Copy Any Design**

Suppose that a bakery owner already has a website and wants it rebuilt on WeInc. She uses Copy Any Design, the WeInc plugin for Claude that recreates a website's design as a live site for the user's business.

She shares the link and types one of the requests from WeInc's listing: "Rebuild my website on WeInc". For a site that belongs to someone else, WeInc says it never takes the words or photos. This site is hers, so a different rule applies: her own words and pictures are kept once WeInc confirms that she owns it.

Had she started from another business's page, the matching request would have been "Copy this website's design for my bakery", and she could have added "Use my own photos".

The plugin provides ten tools. They are `copy_design`, `design_from_screenshot`, `import_design`, `read_design`, `refine_design`, `publish_website`, `my_websites`, `website_details`, `check_domain` and `connect_domain`.

Cost enters when she chooses an address. Making the site and publishing it on its weinc.app address are free under WeInc's terms for the plugin. If she wants the bakery's own domain on the site, she needs a paid WeInc plan. Removing the WeInc badge also belongs to a paid plan, so she would need one for that change even if she kept the weinc.app address.